Stopping a live session turns it into a full meeting record, with a summary and with diarization, the labeling of who spoke. For spoken input of another kind, dictation puts text directly where the cursor sits, and it relies on the same local engine. Both features are listed for Minutes Conversation Memory, the on-device conversation-memory plugin in the Claude marketplace on claude.com.